**Am I right that Carvana lets some non-engineers use Fable? I thought I saw something about a lawyer.**

Yes. Anthropic's case study says Carvana made Fable available to select power users beyond engineering. One example is a senior attorney who used Fable to work across large transaction document sets, where it maintained consistency even deep into lengthy reviews. The attorney particularly valued two things: Fable's ability to distinguish between facts and estimates, and its ability to identify gaps in the source material instead of filling them with plausible answers. In the attorney's words, "In my work, a confident wrong answer is far worse than no answer."